The scoring kiosk at a bowling alley runs on Go, and a developer is letting Claude combine two players' pin counts. His first draft of the function takes two integers and returns an `int`, which is not the shape the SDK expects.

A handler for the Go tool runner, the beta SDK feature that executes tools when Claude calls them, has a fixed form. It receives a `context.Context` and a typed input struct, and it returns an `anthropic.BetaToolResultBlockParamContentUnion` along with an `error`. A number has to be encoded as a string first, then placed in `OfText`:

```go
func(ctx context.Context, input CalculateSumInput) (anthropic.BetaToolResultBlockParamContentUnion, error) {
	return anthropic.BetaToolResultBlockParamContentUnion{
		OfText: &anthropic.BetaTextBlockParam{Text: fmt.Sprintf("%d", input.A+input.B)},
	}, nil
}
```

`CalculateSumInput` is his own struct with `int` fields `A` and `B`. The function is passed as the third argument to `toolrunner.NewBetaToolFromJSONSchema`.